File bytes, skill content and batch results can all be downloaded by a principal that holds only read permissions on Claude Platform on AWS. Those downloads fall under `GetFile`, `GetSkill` and `GetBatchInference`, each of which is matched by a `Get*` wildcard. The verb at the start of an IAM action name is chosen consistently so that `Get*` together with `List*` selects exactly the read-only side. AWS calls this verb-then-noun naming pattern `VerbNoun`.